Before approving a new tool, the managing partner of a financial planning firm wants a short list of what her staff would actually do with it. A colleague has suggested the Orion plugin from the Claude marketplace, which brings Orion Connect portfolio data and the Redtail CRM together in Claude.

Orion's listing names four main uses. The first is preparing for client meetings, where a client update becomes an agenda with proposed talking points. The second is capturing follow-ups, where meeting notes become a summary with action items, owners and next steps. The third is prioritizing the opportunity pipeline, including a list of prospects and clients worth contacting next. The fourth is turning reports into talking points for a client or team conversation. The partner can compare those four against her team's routine.